# Code Review: A Download Loop for Managed Agents Session Files

A pull request adds this TypeScript loop to collect files from a Claude Managed Agents session through the beta Files API:

```typescript
const files = await client.beta.files.list({
  scope_id: session.id,
  betas: ["managed-agents-2026-04-01"],
});
for (const f of files.data) {
  const resp = await client.beta.files.download(f.id);
  fs.writeFileSync(f.filename, Buffer.from(await resp.arrayBuffer()));
}
```

**Keep the download mechanics.** Calling `client.beta.files.download(f.id)`, turning the response into bytes with `Buffer.from(await resp.arrayBuffer())` and saving them with `fs.writeFileSync` is the correct sequence.

**Blocking: `f.filename` is used as the write path.** That value is untrusted input, and this line lets it decide where the process writes. Derive the path from IDs instead, in the form `session_files/${session.id}/${f.id}`, and keep the filename for display only.

**Blocking: every entry is downloaded.** A listing scoped to a session contains the files that the application mounted into it as well as the files that the agent created. The loop needs to test `f.downloadable` and move on when the entry can't be downloaded.

**Non-blocking: no retry.** The caller runs this loop right after the `session.status_idle` event. Indexing trails that event by about 1-3 seconds, so the first listing may come back empty. Please repeat the call once or twice in that case.

Suggested replacement for the loop:

```typescript
const outDir = `session_files/${session.id}`;
fs.mkdirSync(outDir, { recursive: true });

for (const f of files.data) {
  if (!f.downloadable) continue;
  const resp = await client.beta.files.download(f.id);
  fs.writeFileSync(`${outDir}/${f.id}`, Buffer.from(await resp.arrayBuffer()));
}
```